Idle sessions continue to use storage on Docker Compose once self-hosted Claude Managed Agents has been upgraded from 0.16.0 or earlier, because a session's `/workspace` is usually kept through 7 days of inactivity. An operator should allow room on the disk for these directories. One who wants them gone sooner can choose a shorter value, `3d` for example, and assign it in `.env` to `CMA_SANDBOX_WORKSPACE_KEEP`.